A team lead is about to release a local tool that gives Claude access to users' machines, and wants a last review list for the morning of launch.

The security reference of the `build-mcpb` skill, in Anthropic's `mcp-server-dev` plugin, ends with a checklist for local MCP servers. It matters because MCPB, the bundle format, provides no sandbox. Before shipping:

- Every path parameter goes through a containment check, confirming it stays inside its root.
- There is no `exec()` or `shell=True`, only `execFile` or array argv.
- Write and delete tools are split from read tools, with the `readOnlyHint` and `destructiveHint` annotations set.
- File reads, listing lengths and search results have size caps.
- Secrets are never logged or returned in tool results.
- The server has been tested with adversarial inputs: `../../etc/passwd`, `; rm -rf ~` and a 10GB file.